**Blocks with no rule name in older telemetry**

Telemetry from some Claude Code versions shows classifier blocks with no policy or rule name even though `OTEL_LOG_TOOL_DETAILS=1` was set. The version can explain the gap. Blocks in which the auto mode classifier named a policy carried no name until v2.1.323, and blocks decided by server-side classifier review carried none until v2.1.302. The attribute missing in both cases is `classifier_category`, which first requires v2.1.301 and belongs to the `claude_code.tool_decision` OpenTelemetry event.